AI Fluency for Scientists (beta) is a course on Claude Academy. It is a structured program that teaches scientists how to approach their work in an AI-fluent way. The course contains 40 lessons and takes about 3 hours in total. It is in beta, and finishing it does not earn a completion badge.